An IT administrator at a game studio has just deployed Claude Desktop with a list of permitted network hosts and permitted project folders. He told the team that confined commands would no longer need sign-off. A day later the engineers report that Claude still asks before many terminal commands, and he wonders whether the confinement failed.

The prompts don't show a failure. Running inside the sandbox that `allowedEgressHosts` and `allowedWorkspaceFolders` produce doesn't by itself stop approval requests in Code sessions. Claude Code's `sandbox.autoAllowBashIfSandboxed` setting is off by default, so in **Manual** and **Accept edits** modes many sandboxed commands still pass through the regular permission flow.

Setting it to `true` lets most sandboxed commands run without asking. If he sets it in Claude Code managed settings, he should first check the interaction, because those settings can replace the sandbox that Claude Desktop supplies.